**Before I write an orchestrator that calls Claude once for number crunching and again for slides: is chaining really required with Agent Skills?**

No. A single `client.messages.create` call in the Python SDK can carry several Skills, which covers workflows that span more than one kind of work. For a prompt like "Analyze sales data and create a presentation", put the Excel Skill (`xlsx`), the PowerPoint Skill (`pptx`) and your own custom Skill together in `container`, and include the code execution tool that all Skills require.

```python
client = anthropic.Anthropic()

response = client.messages.create(
    model="claude-opus-5-6",
    max_tokens=4096,
    container={
        "skills": [
            {"type": "anthropic", "skill_id": "xlsx", "version": "latest"},
            {"type": "anthropic", "skill_id": "pptx", "version": "latest"},
            {
                "type": "custom",
                "skill_id": "skill_01AbCdEfGhIjKlMnOpQrStUv",
                "version": "latest",
            },
        ]
    },
    messages=[
        {"role": "user", "content": "Analyze sales data and create a presentation"}
    ],
    tools=[{"type": "code_execution_20250825", "name": "code_execution"}],
)
```